Arif Ramirez is an owner setting up Claude Tag for a new Slack channel that outside contractors will join. He wants to decide how guests are handled while creating the channel, and his team has complained that Claude's running task list floods busy threads.

In the Claude Code 2.1.274 release, Claude Tag admin settings added a Guests setting to the Add channel and Add workspace forms. Owners can pick Inherit, Allow, Channel only or Restrict up front, so Arif makes his choice in the Add channel form itself.

The same release improved Claude's live progress checklist in Slack. It is now capped at 2,000 characters and reposted at most every 15 minutes in busy threads, and older "Latest task list" links are updated.